A veterinary researcher has been recording voice memos on his phone, transcribing them by hand, and pasting the text into Claude. The transcription step takes longer than the thinking did.

Dictation in a Claude chat removes that step. He opens the chat and clicks the microphone button, and what he says is turned into text in the message box. When he has finished speaking, he presses Enter to send the message and reads Claude's reply. If he can't find the microphone button, he can ask Claude how to turn on dictation. Because speech is messier than typing, it is worth checking what Claude did with what he said.